`match.subject_prefix` and `match.audience` are the federation rule fields that restrict Claude API access to one Idira Secure Workload Access (SWA) workload under Workload Identity Federation. Give `subject_prefix` the workload's full SPIFFE ID and set `audience` to `https://api.anthropic.com`. The rule also references the issuer, target service account, and workspace:

```json
{
  "name": "swa-prod-my-service-account",
  "issuer_id": "fdis_...",
  "match": {
    "subject_prefix": "spiffe://prod.example.com/k8s-nodegroup/ns/my-namespace/sa/my-service-account",
    "audience": "https://api.anthropic.com"
  },
  "target": {
    "type": "service_account",
    "service_account_id": "svac_..."
  },
  "workspace_id": "wrkspc_...",
  "oauth_scope": "workspace:developer",
  "token_lifetime_seconds": 600
}
```